One workspace per customer, with one IAM role confined to each, is achievable on Claude Platform on AWS with a short policy. For a role that authenticates with AWS SigV4 only, a single statement does it:

```json
{
  "Version": "2012-10-17",
  "Statement": [
    {
      "Effect": "Allow",
      "Action": "aws-external-anthropic:*",
      "Resource": "arn:aws:aws-external-anthropic:us-west-2:123456789012:workspace/wrkspc_01AbCdEf23GhIj"
    }
  ]
}
```

If the role uses an API key, append a second `Allow` statement for `aws-external-anthropic:CallWithBearerToken` with `"*"` as its resource. The resulting pattern is called per-customer workspace isolation.